**The single content difference for async results**

Whatever an ordinary `tool_result` block may hold, a running result or a late result of an async tool call on the Claude API may hold too, with one exception. When a tool's output includes the excepted block type, the application lets the tool finish and then answers the call once, with a final result that is also its first. The block type that requires this treatment is `tool_reference`, which neither a running result nor a late result can contain.